**Through the Server or through an Agent?**

To publish a trust domain's JWT signing keys for Claude API federation, the SPIRE OIDC Discovery Provider needs a route to the bundle. One route goes to SPIRE Server's privileged API socket, which works only when the provider can reach it; the `server_api` block sets this up. The other goes through a SPIRE Agent's Workload API. It suits a provider placed on a node with no path to the Server, or one that should be kept away from the Server API. That second route is the `workload_api` block, which takes `socket_path` and `trust_domain`.